**Does every request containing thinking blocks get a prefix check, or only some?**

Only some. The prefix check, which verifies that the content before a thinking block hasn't changed, runs on the Claude API and on some cloud platforms. Two conditions must both hold: a model with preserved thinking produced the block, and the request goes to a model with preserved thinking. Those models are Claude Fable 5.2 and 5.1, Claude Mythos 5.2 and 5.1, Claude Opus 5.6 and 5.5, Claude Sonnet 5.6 and 5.5, and Claude Haiku 5.5. On the Claude API, other models such as Claude Opus 5 don't run the check, and the blocks they produced aren't covered by it.